A PDF citation that reads "1 to 2" can look like a passage running over two pages, yet it may refer to the first page only. That was the case in the Claude Cookbook's Citations example for the Claude API (Python SDK, model `claude-sonnet-5-5`), where revenue sentences located on page 1 of Amazon's 2023 shareholder letter were cited with a start of 1 and an end of 2. Pages in a `page_location` citation count from 1 in `start_page_number`, and the field that sits one beyond the final cited page is `end_page_number`.